**Questions and answers: fallback credit with several workspaces, organizations and platforms**

*What does fallback credit do?*
It lets you take a request that one Claude model refused and retry it on another model without being charged a second time for caching the conversation. The feature is in beta on every platform that offers it, and its beta header is `fallback-credit-2026-07-01`. The refusal supplies a token, and the retry presents it as `fallback_credit_token`.

*Our staging workspace replays refusals from production. Can it redeem their tokens?*
No. The retry fails with a 400 `invalid_request_error` reading `fallback_credit_token: does not belong to this workspace`. Only the workspace that received the refusal can send the retry.

*What if the second credential belongs to a different organization?*
The 400 then says `fallback_credit_token: does not belong to this organization`. Use the credentials that sent the refused request.

*Why does our Amazon Bedrock log end with `this account`?*
That is the wrong-organization error in its wording for Amazon Bedrock and for Claude Models on Google Cloud (Google managed). Those platforms have no workspaces, and the token is bound to your caller identity. The fix doesn't change: retry with the same credentials.

*Microsoft Foundry refused a request. May we retry through the Claude API with its token?*
A token is redeemable only on the platform that issued it. Crossing over returns the 400 `fallback_credit_token: was issued on a different platform`. Either send the retry on Microsoft Foundry, or leave the token off and retry elsewhere without it.